Growth in the number of cloud environments that call Claude means more links to create, since every AWS account sending user profile IDs to Amazon Bedrock and every Google Cloud project sending them to Claude Models on Google Cloud (Google managed) needs one to the organization where the profiles are created. Self-service linking doesn't continue indefinitely. The Verification Portal limits how many accounts or projects you can link, and additional links beyond that point are arranged through your Anthropic account team.